Reading code alone, Ingrid's review of a file viewer found memory bugs but said nothing about how a bad file would reach someone or what would follow. The Claude Cookbook recipe "The vulnerability detection agent" (April 22, 2026) addresses that gap with a bootstrap-then-interview threat model, run as a multi-turn `ClaudeSDKClient` session in the Python Claude Agent SDK with `claude-opus-4-7`. In the sample run on the demo CLI `canary`, the initial draft had threats T1 to T7. The refined `THREAT_MODEL.md` added four marked "(new)":

- T8, social-engineering delivery through email attachments, messenger drops or browser downloads
- T9, file-association or handler registration
- T10, post-exploitation blast radius
- T11, corpus/fuzzing exposure, since `afl-fuzz` or `libFuzzer` would quickly produce crashing inputs

Applying the method to a real target requires authorization.